**Q: Same computer use agent, two platforms: the Claude API and Amazon Bedrock. With Claude Fable 5.2, why does only one of them fail?**

Your agent likely declares the earlier `computer_20251124` tool. Claude Fable 5.2 and Claude Mythos 5.2 support computer use through the `computer_toolset_20260801` toolset, and a request declaring the earlier tool gets a 400 `invalid_request_error` on every platform but one. Amazon Bedrock is that exception: both models accept `computer_20251124` there. With Bedrock's InvokeModel API, the request body must carry the beta value in its `anthropic_beta` array:

```json
"anthropic_beta": ["computer-use-2025-11-24"]
```

That explains why Bedrock succeeds. To get the Claude API side working, migrate the integration from `computer_20251124` to `computer_toolset_20260801`.